**When an answer from Claude is shorter than expected**

A reply from Claude may come back too short, or it may cover only part of what was asked. For a person facing either outcome, the advice in the Claude Help Center points to the wording of the request. The suggested action is to consider retooling the prompts, that is, changing how they are written before sending them to Claude.